**Anthropic Python SDK: I have a user ID and a workspace ID. How do I get, edit or drop that one member?**

Three methods on `client.organization.workspaces.members` share the path /v1/organizations/workspaces/{workspace_id}/members/{user_id}. `retrieve(user_id, *, workspace_id)` sends a GET and `update(user_id, *, workspace_id, **params)` sends a POST, and both return a `WorkspaceMember`. `remove(user_id, *, workspace_id)` sends a DELETE and returns a `MemberRemoveResponse`.

```python
# client is an Anthropic Python SDK client; params holds the request parameters
members = client.organization.workspaces.members
member = members.retrieve(user_id, workspace_id=workspace_id)
member = members.update(user_id, workspace_id=workspace_id, **params)
result = members.remove(user_id, workspace_id=workspace_id)
```

Although the workspace comes first in the URL, the user ID comes first in the Python call. You must pass `workspace_id` as a keyword argument in all three.